**Two risks of `max` effort**

`max` effort on Claude Sonnet 5.6 carries two risks, which is why it should be the last of the five levels you try. First, it can spend many more tokens and still give no better result. Second, it can reach `max_tokens`, the request's output limit, and return no text. In the Java and PHP SDKs that limit is `maxTokens`, and in C# and Go it is `MaxTokens`.